Account Brain is the part of Cora, a plugin in the Claude Marketplace, that holds persistent memory about a company's customers. Cora's listing says that this memory spans five sources: the company's CRM (customer relationship management system), support tickets, product usage, calls and Slack. The listing states the result as every query being "grounded in the whole customer relationship rather than one system's view of it."